# MCP Filesystems working group

The Filesystems working group of the Model Context Protocol (MCP) works on aligning MCP Resources with general filesystem semantics. It has three leads: Sambhav Kothari (GitHub `sambhav`), Ola Hungerford (`olaservo`), and Daniel Temesgen (`DanielTemesgen`). Its channel on Discord is `#filesystems-wg`, and it is one of MCP's active, chartered working groups.